Six kinds of failure are reported by the web search tool on the Claude API, each inside a `web_search_tool_result` block. An oversized search request, usually caused by a long domain filter list, yields `request_too_large`, while an overlong query yields `query_too_long`. A bad search query parameter produces `invalid_tool_input`. Going past the rate limit gives `too_many_requests`, and going past the permitted number of tool uses gives `max_uses_exceeded`. An internal error shows up as `unavailable`. Each value is found in the `error_code` field of the `web_search_tool_result_error` object.